**Q: Which AWS services does the AWS Core plugin cover? Is Bedrock in there?**

Amazon Bedrock is included, together with its Knowledge Bases and Guardrails. AWS Core is a plugin in the Claude plugin marketplace for building, deploying, and operating applications on AWS, and its listing says it has skills to use these core services:

- Lambda
- API Gateway
- Step Functions
- ECS/Fargate
- ECR
- IAM
- Amazon Bedrock with Knowledge Bases and Guardrails
- AWS Blocks

Databases are listed as a separate group of skills in AWS Core, so services such as DynamoDB and RDS appear there and not in this list. Infrastructure-as-code with CDK and CloudFormation is a further group of skills in the same plugin.